Code style shows which Zoom Meeting SDK web integration a project uses. Promise-based APIs with `ZoomMtgEmbedded.createClient()`, installed through npm, mean Component View. Callback-style calls on `ZoomMtg.*`, loaded from the CDN, mean Client View. This distinction is laid out in "Forum-Derived Top Questions (Meeting SDK)", a reference file in the partner-built Zoom plugin for Claude in the knowledge-work-plugins GitHub repository.